`fromEnv()` ties webhook verification in the Anthropic Java SDK to one environment variable, `ANTHROPIC_WEBHOOK_SIGNING_KEY`. A client created this way reads from it the secret used to verify Claude Managed Agents (beta) webhooks. With the secret supplied there, `UnwrapWebhookParams` can be built from just the body and the headers.

```java
var client = AnthropicOkHttpClient.fromEnv(); // reads ANTHROPIC_WEBHOOK_SIGNING_KEY

var webhookEvent = client.beta().webhooks().unwrap(UnwrapWebhookParams.builder()
    .body(rawBody)
    .headers(Headers.builder().putAll(requestHeaders).build())
    .build());
```